The initiating-coverage skill in Anthropic's financial-services repository sets a different input check for each of the five tasks that produce an equity research initiation report. Task 1, company research, is independent and needs no verification. Task 2, financial modeling, checks that historical financials are available. Task 3, valuation, checks that the financial model exists and is accessible. Task 4, chart generation, checks that the Task 2 model and the Task 3 valuation both exist. Task 5, report assembly, checks that Tasks 1, 2, 3 and 4 are all complete.